**Q: Building one shared HTTP client for Claude's enterprise admin stuff: user management, analytics, compliance exports. Is there a header all of them should carry?**

Add `anthropic-version` to every request, as you would in the rest of the Claude API. That applies to:

- the Claude Enterprise endpoints of the Admin API, meaning user management and spend limits
- the Claude Enterprise Analytics API
- the Compliance API

The guides for these endpoints were updated on September 1, 2026 to show the header. If you are working from examples copied before that date, they may not include it. Setting `anthropic-version` once as a default in your shared client covers all three groups.